Yuki left her terminal sitting in `.claude/worktrees/feature-auth` overnight. In the morning she tries to pick up yesterday's Claude Code session from that same folder, and the message tells her to `Run the resume from the project checkout`. She wonders whether the folder is corrupted.

That folder is a git worktree, the separate working directory Claude Code created for her session, and nothing is wrong with it. This wording, like the related `launch from the parent checkout`, indicates that Claude Code was started from within the worktree itself. Such text can follow a `Refusing to use <path>` error or appear in a resume message.

Yuki changes directory to the main checkout, the repository root, and launches Claude Code from there. She has no need to delete or recreate the worktree.